Besides interactive use, the `ant` CLI fits into scripts and automated jobs, and Claude Code can use it too. Its `ant apply` command (CLI version 1.30.0 or later), which syncs Claude API resources with files, shows what automation requires. With no terminal attached, the command prints its plan and stops, so an unattended run needs `--yes` to apply without confirmation:

```bash
ant apply --yes .
```

The `.` names the project directory. A bare `ant apply --yes` reconciles only files that the lockfile `claude-lock.json` already tracks and skips a newly added one.